The HTTP method of a group request tells you which scope the key must hold in a Claude Enterprise (claude.ai) organization. Looking at groups through the Claude Admin API uses `GET`, and the matching Enterprise Admin API key scope is `read:rbac_groups`. Anything that changes a group, such as giving it a new name, uses `POST` or `DELETE`, and those methods need `write:rbac_groups`.